# How to list workspace membership activity with the Claude Compliance API

Five activity types in the feed at `GET /v1/compliance/activities` describe workspace membership. Three record changes and two record reads.

**1. Filter the request.** Pass the types you want in the `activity_types[]` query parameter, which cannot be combined with `exclude_activity_types[]`. This request returns additions only:

```
GET /v1/compliance/activities?activity_types[]=platform_workspace_member_added
```

**2. Read the changes.** Each of these activities names the member in `user_id` (a tagged ID) and the workspace in `workspace_id`.

- `platform_workspace_member_added` means a member joined the workspace. Check the optional `source` field: `claude_code_sign_in` marks a member who was added automatically because they signed in to Claude Code. For other additions the field is absent.
- `platform_workspace_member_updated` means a member was changed. The optional `updates` array holds one object per entry, with a `type` that names the changed member field (`workspace_role` or `unspecified`) and two strings, `previous_value` and `current_value`.
- `platform_workspace_member_removed` means the member in `user_id` was taken out of the workspace.

**3. Add the reads if you need them.** Looking at membership is logged too. When one member is viewed, the feed records `platform_workspace_member_viewed` with `user_id` and `workspace_id`. When a workspace's members are listed, it records `platform_workspace_members_listed`, which carries `workspace_id` and has no `user_id` field. The plural "members" appears only in that second type name.

**4. Page to the end.** A page can hold fewer than `limit` activities while `has_more` is still `true`, so continue requesting pages until `has_more` is `false`.